Amara runs an MCP server for a small print shop. One tool asks the customer for a paper size, and her handler treats anything other than an answer as a failed order. Customers who closed the dialog by accident and customers who refused get the same dead end.

Her question is an elicitation, the Model Context Protocol (MCP) feature for requesting user input through the client. The 2026-07-28 specification says that servers should handle each of the three response actions appropriately:

- On `"accept"`, the server processes the submitted data.
- On `"decline"`, it handles an explicit refusal, for example by offering alternatives.
- On `"cancel"`, it handles a dismissal, for example by prompting again later.

Amara can branch on the `action` field: place the order on accept, suggest another option on decline, and ask again later on cancel.